Each time Wen adjusts the public catalog tool on her stationery shop's MCP server, she opens a full chat session, types a question, reads the reply and quits. She wants a single terminal command that exercises just that tool.

Claude Code's `claude -p` does this, as it sends one prompt and prints the answer. With Claude Code installed and signed in, she first adds the local server under the name `authtest`, then names the tool in `--allowedTools`:

```bash
claude mcp add --transport http authtest http://localhost:3000/mcp
claude -p "List the products from the authtest server." --allowedTools mcp__authtest__list_products
```

Her server uses lazy authentication, meaning that sign-in is requested only for tools that need the user's account. Because `list_products` is a public tool, Claude reports the products and no sign-in prompt appears. For another server, she would substitute its URL and tool names.